**`jwks={"type": "discovery"}` on the GitHub Actions issuer**

`jwks` is one of three arguments used to register GitHub Actions as an issuer for workload identity federation in the Claude Admin API. For GitHub Actions it is set to `{"type": "discovery"}`, and it goes with a `name` and the `issuer_url` shown in this Python SDK call. Federation issuer endpoints reject API keys, so the client needs an `org:admin` OAuth token, read from `ANTHROPIC_AUTH_TOKEN`.

```python
issuer = client.beta.organization.federation.issuers.create(
    name="github-actions",
    issuer_url="https://token.actions.githubusercontent.com",
    jwks={"type": "discovery"},
)
```